**Why limit data is missing from a Claude Code status line**

A Claude Code status line that prints nothing for limit usage may be missing one of two conditions. First, the user must be either a claude.ai subscriber on Pro, Max or Ultra, or someone whose Claude apps gateway sets a spend limit for them. Second, the session must already have had an API response, so the data is unavailable at startup even for eligible users. Until both hold, the JSON sent to the script on stdin has no `rate_limits` object.